Four inputs get a parameter review under way: a description of the project as it stands, the scientist's own list of which choices must stay (fixed) and which could change (floating), the core expertise of the lab, and the aspect the scientist finds most exciting. The Parameter Fixation Strategy skill, Skill 4 of scientific-problem-selection in Anthropic's bio-research plugin, requests these to begin its Phase 1.